**As I understand it, an organization-scoped Claude API key always needs the workspace header, Admin API calls included. Can someone confirm before I write our Admin API script?**

That understanding is wrong for the Admin API. The `anthropic-workspace-id` header, which holds a workspace ID in the form `wrkspc_...`, is indeed required on Claude API requests made with a key scoped to the whole organization. Admin API requests are carved out of that rule: they refuse the header, and the scope of the key doesn't change this.

For your script, leave `anthropic-workspace-id` off every Admin API request. If the same codebase also calls the Messages API at `https://api.anthropic.com/v1/messages` with an organization-wide key, those calls do need it, so attach the header per request type instead of in a shared default list.